**Q: Can I check on a long Claude Tag job in Slack without derailing it or cluttering the thread for everyone?**

Yes. In the same thread, send:

```
@Claude !status
```

Claude responds with a note that only you can see, saying whether it's still working and for how long. The check doesn't interrupt the work. If the note says Claude got disconnected, @-mention Claude in that thread and it picks up where it left off, with no restart needed. Use `!status` first whenever Claude has reacted or shown a working indicator without replying, since a quiet session may still be partway through a long task.